While building a report that groups Claude-made files by the conversation they came from, an IT administrator at a university notices two oddities. Some files show no conversation at all, and one file she has seen in several conversations lists only a single one.

Both results match how the Claude Compliance API defines the field. Its metadata object for a generated file, `GeneratedFileRetrieveResponse`, includes `claude_chat_id`, typed as string or null, which identifies the chat the generated file belongs to. When several chats use the file, the field gives one of them. When no chat is recorded for the file, the field is null.

Her report therefore needs a group for files whose `claude_chat_id` is null. It also should not read the value as a full list of the chats that use a file, since it holds a single chat ID.